**Computer use in Claude Code Desktop and in the CLI**

Computer use plays a different part depending on where Claude Code runs. In Claude Code Desktop, it provides screen control for apps that don't have a dedicated pane. The iOS Simulator does have one, the iOS Simulator pane (public beta on macOS), where Claude controls the simulator directly without computer use. In the Claude Code CLI, computer use is the way Claude reaches the iOS Simulator.